**Q: We sign in to Claude Code with an API key from the console. Can we use `--channels`, and is there anything extra to configure?**

You can as of Claude Code 2.1.128, the release that made `--channels` work with console authentication, meaning authentication by API key. Whether extra configuration is needed depends on your organization. Console organizations that have managed settings must turn the feature on explicitly by setting:

```
channelsEnabled: true
```

If your console organization uses managed settings and `--channels` isn't working, confirm two things: that you are on 2.1.128 or later, and that `channelsEnabled: true` has been set.